**Porting plugin checks between Go, C#, Java and PHP**

Code that inspects Claude Enterprise plugins needs its field names adjusted when it moves between SDK languages. A Go or C# program reads the pin flag, scan result and update time as `ServedVersionPinned`, `ContentScan` and `UpdatedAt`. The same logic in Java or PHP uses `servedVersionPinned`, `contentScan` and `updatedAt`. In the Plugins API's JSON responses, those values appear under the names `served_version_pinned`, `content_scan` and `updated_at`.